An empty list and a `404` mean different things when a Claude Enterprise administrator asks who a plugin is shared with. The `404` comes back for an organization-owned plugin, since only member-owned plugins have shares. The empty list comes back for a member's plugin that has not been shared. Both responses come from `GET /v1/organizations/plugins/{plugin_id}/shares` in the Plugins API, which needs `read:plugins`; the API offers no way to modify a share.